`has_more` is a boolean in Claude API list responses, and finding it says nothing definite about the cursor scheme. Endpoints that take `after_id` / `before_id` (Message Batches, Models and several Admin API endpoints) return it with `first_id` and `last_id`. Some endpoints on the `page` scheme, the one most Claude Managed Agents (beta) lists use, return it too, next to `next_page`. The reference page for a given endpoint states exactly which pagination fields it has.